**Standard Webhooks headers on MCP event deliveries**

The Standard Webhooks signature scheme is what SEP-3415 (the MCP Events Extension, created 2026-10-05) uses to sign webhook deliveries. Each POST from the MCP server carries three headers from that scheme: `webhook-id`, `webhook-timestamp` and `webhook-signature`. The signature value begins with `v1,` and continues with a base64 HMAC-SHA256, keyed with the subscription's secret, over the ID, a dot, the timestamp, a dot and the request body.

```
webhook-signature: v1,<base64 HMAC-SHA256(secret, "<webhook-id>.<webhook-timestamp>." + body)>
```